**Judging whether an agent eval suite is effective**

Regressions caught in CI, set against those found in production, show after the fact whether testing an agent's configuration is doing its job; the comparison draws on the incident tracker. Earlier signals are the trend in the suite's pass rate and the time that passes between a production incident and its addition as a permanent test case. Anthropic's AI-native SDLC playbook of August 21, 2026 uses these as the lagging and leading indicators, respectively, for its continuous evals play.